**On Microsoft Foundry, can I change Claude's tools by value after the conversation has started, or only by reference?**

Foundry allows both, provided you send the beta `inline-tools-2026-09-15`. That beta enables mid-conversation tool changes by value or by reference on the Claude API, Claude Platform on AWS, Claude Models on Google Cloud (Anthropic managed) and Microsoft Foundry. The other beta, `mid-conversation-tool-changes-2026-07-01`, changes tools by reference.

Mid-conversation tool changes are in beta on the Claude API, Claude Platform on AWS, Amazon Bedrock, Vertex AI and Foundry. Bedrock and Vertex AI are absent from the `inline-tools-2026-09-15` platform list, and per the docs the feature doesn't work through Bedrock's InvokeModel API. Supported models match those for mid-conversation system messages, so Claude Sonnet 5 is out.